Two products that call the Claude API from the same organization can have their usage and costs reported apart while billing remains centralized. The way to get that split on Claude Platform is to create a dedicated workspace for each project or product and run its requests there. This arrangement, known as project-based organization, is one of the common workspace use cases, alongside separation by environment and isolation by team.